**My agent was in auto mode. I changed the model and now my approval callback keeps firing. Did I break something?**

Probably not. The likely cause is that the new model is one that auto mode doesn't support. In the Claude Agent SDK, with Claude Code v2.1.299 or later, switching to such a model through `set_model()`, `setModel()`, or `applyFlagSettings()` moves the session from `auto` to the `default` permission mode.

From that point, any tool call that needs approval and matches no allow rule reaches `canUseTool`, the callback your application provides for calls that still need approval. To confirm the cause, look for a `system` message with subtype `status` and `permissionMode` set to `"default"`. If your application allows model changes, be ready for `canUseTool` to handle these calls.